One way to structure a series of Claude API calls is to separate making something from judging it. One part, called the producer, receives the input and creates the output. Another part, called the grader, checks the producer's submission against some criteria. A workflow arranged around this pair of roles follows the evaluator-optimizer pattern, one that has worked well for other engineers.